A moving company has two Claude projects in separate organizations: a truck-loading planner for dispatchers, and a packing-checklist app that the public will use next quarter. The platform lead wants a list of preparation work before signing up for Anthropic's added safeguards.

Enterprise Frontier Safeguards (EFS) is in beta on Claude Platform, and the Verification Portal (portal.anthropic.com) can ask the company to confirm program requirements before it accepts the terms. One is phishing-resistant multi-factor authentication. Another is traffic separation, which depends on the use type. For **Internal use**, like the dispatchers' planner, traffic gets separated with workspaces within 2 weeks. For **Customer use**, like the checklist app, traffic gets separated with user profiles before customers are served. The company can also be asked to respond to Anthropic's alerts within 48 hours and report back within 7 days.

Anything unclear goes to the Anthropic account team or support before acceptance.